**How Claude knows the editing parameters when you never listed them**

A request can omit any description of `command`, `path`, `old_str` or `new_str`, and Claude's file-editing calls still use those fields. The reason is that their schema is part of Claude's model itself. Developers don't provide it, and they have no way to change it. Other tools in the Claude Messages API work differently, because the developer passes an input schema for each of them. Anthropic's term for this design is schema-less, and it applies to the text editor tool, named `str_replace_based_edit_tool`.